Which hostname goes in the request form? An engineer at a solar installation firm is filing a ticket with the certificate team so that claude.ai can reach a private `docs` server.

With an MCP tunnel in Claude Enterprise and the **Your own server certificate** option, finish these steps before deploying:

1. In your certificate system, create a self-signed root certificate authority (CA) that meets all the CA certificate requirements, and save its certificate as `ca.crt`.
2. Issue `tls.crt` and `tls.key` directly from that CA, meeting all the server certificate requirements.
3. Add the CA to the tunnel with an Owner.
4. Check the server certificate, and continue only if it passes.

Using the domain from the tunnel's page, the certificate names either the wildcard `*.<your-tunnel-domain>` or each route's hostname, such as `docs.abc123.tunnel.anthropic.com`. Dedicate the CA to the tunnel.